**Q: Our team has a house template. I gather the dcf-model skill's blue-and-grey fills are fixed?**

They are only defaults. The dcf-model skill in Anthropic's anthropics/financial-services repository says user-provided templates or explicit color preferences always override them. Otherwise it uses three blues, one grey and white:

- Section headers: dark blue `#1F4E79`, white bold text.
- Sub-headers and column headers: light blue `#D9E1F2`, black bold text.
- Input cells: light grey `#F2F2F2` or plain white, blue font.
- Calculated cells: white, black font.
- Output rows such as per-share value and EV (enterprise value): medium blue `#BDD7EE`, black bold font.

By default, the skill says not to add greens, yellows, oranges or multiple accent colors as fills.